**Q: I'm moving from the Claude Messages API to Claude Managed Agents. Where does effort go, and will the default match what I had?**

In Claude Managed Agents, effort is always on, and you have two places to set it: the `effort` field on the agent's model object, or a session's model override. This differs from the Messages API, where the level goes in `output_config.effort` on each request.

Don't count on the default carrying over. When no value is given, Managed Agents applies a default level, and for some models that level is not the one the Messages API uses. Set `effort` explicitly if you want a known level controlling how many tokens Claude spends.